**Handling errors from the tunnel certificate lookup: anything beyond the usual HTTP errors?**

Our handler for the Admin API's Get Tunnel Certificate call only covers the generic errors. I figured an endpoint this simple has no codes of its own.

**Answer:** It has one. The Claude Admin API's Get Tunnel Certificate endpoint, which fetches a certificate on an MCP tunnel, can return `sandbox_egress_restricted` with HTTP status 403. You will find that code in the response body as the value of `error.details.error_code`, so read that field when a 403 arrives. Keep your generic handling as well, since any method can return the general HTTP errors. The endpoint itself is deprecated, superseded by `/v1/tunnels` on the Claude API, and will be removed after a migration window.